The Lusha plugin for Claude lists six included components: `enrich-contact`, `lookalike-prospect`, `outreach-research`, `outreach-sequence`, `prospect` and `save-or-export`. Between them they look up a person, find similar companies or contacts, build a positioning brief, draft outreach, build targeted lists, and save or export the results. Lusha is a B2B database and sales intelligence platform listed in the Claude marketplace.